**If I configure nothing, which proxy do local Code tab sessions in Claude Desktop use? Our PAC file has lots of per-host rules, so I assume they all carry over.**

The rules don't carry over as a set. By default, Claude Desktop reads its own proxy settings, such as those of the operating system or a proxy auto-config (PAC) file, and hands local sessions a single address. That address is the HTTP or HTTPS proxy, if there is one, for the host that receives the sessions' model requests. Claude Code then sends requests for any host outside the `NO_PROXY` list through that proxy. gRPC telemetry is an exception, as it can connect directly. Hosts your PAC file sends direct belong in `NO_PROXY`.